Before a message or a new title order goes out, the user sees it in full, and it is sent only after the user confirms. That rule covers messages to the people on an order and new title orders placed with a title company the user works with. Reading documents shared by the user's title company is another available action. All of this comes from the Claude marketplace listing for the Qualia Connect plugin.